Kenji is building a Windows app for remote guitar repair consultations. When a customer enters the call, his code immediately tries to show the customer's camera, and it fails.

He is subscribing too early. In the Zoom Video SDK for Windows, events arrive in an `IZoomVideoSDKDelegate` subclass, and `onUserJoin` is the wrong callback for this. The "SDK Architecture Pattern" guide in the partner-built Zoom plugin (anthropics/knowledge-work-plugins) says not to subscribe to video there yet, and to wait for `onUserVideoStatusChanged`, when video is ready:

```cpp
void onUserVideoStatusChanged(IZoomVideoSDKVideoHelper* helper,
                              IVideoSDKVector<IZoomVideoSDKUser*>* userList) override {
    for (int i = 0; i < userList->GetCount(); i++) {
        IZoomVideoSDKUser* user = userList->GetItem(i);
        if (user->GetVideoPipe()->getVideoStatus().isOn) {
            user->GetVideoCanvas()->subscribeWithView(hwnd, aspect, resolution);
        }
    }
}
```

The loop walks the user list with `GetCount()` and `GetItem(i)`, and it subscribes only for users whose video status is on.